A ski-resort booking app has an agent that writes a snow report each morning. The season ends in April, and the developer adds a cleanup script to shut the job down, planning to revive it in November with a new start time.

The choice of operation decides whether that plan works. In Claude Managed Agents (beta, header `managed-agents-2026-04-01`), archiving a scheduled deployment, the object that starts sessions on a cron schedule, is terminal. The schedule stops and the deployment can no longer be modified. Anything meant to be reversible calls for pause.

With the Python SDK, the script should choose between these calls:

```python
# Off for the summer, back in November
client.beta.deployments.pause(deployment.id)

# Retired permanently
client.beta.deployments.archive(deployment.id)
```

The HTTP route for archiving is `POST /v1/deployments/{deployment_id}/archive`. The snow report needs the first call; the second suits a resort that has left the app for good.